**Q: My Zoom bot on Windows converts each raw frame to RGB, encodes it and writes it to disk as soon as it arrives, and I keep losing frames. What am I doing wrong?**

The work is happening in the wrong place. In the Zoom Windows Meeting SDK, `onRawDataFrameReceived(YUVRawDataI420* data)` is the callback that delivers each raw video frame, and it should return quickly. The Zoom plugin's raw video capture guide warns that heavy steps inside it, such as RGB conversion, H.264 encoding or saving to disk, may drop frames. Hand the frame to a queue and let a separate thread process it. The guide contrasts the two approaches:

```cpp
void onRawDataFrameReceived(YUVRawDataI420* data) {
    // Fast: Just save to buffer/queue
    frameQueue.push(data);  // Process in separate thread
    
    // Slow: Heavy processing here
    ConvertToRGB(data);     // May drop frames!
    EncodeToH264(data);
    SaveToDisk(data);
}
```

Keep the fast line in the callback and move the three slow calls to the processing thread.